**Removing images, PDFs, page errors, and the long-output path**

Text isn't the only thing that Code Mode code can hand back to Claude. In this experimental Claude Code feature, a `PostToolUse` hook on the `REPL` tool can also withhold pictures, PDFs, and the paths and errors of PDF pages that failed to display. In the copy returned as `updatedToolOutput`, write `"images": []`, `"documents": []`, or `"imagePagesFailed": []`, and send the copy on every run of the hook. From v2.1.331, Claude can also be pointed to the full text of long output, so leave `uncutOutputNote` out.